**For the end-to-end 4D exercise in the K-12 course, can I just make up a practice task and start prompting?**

No, Part I of that exercise in Claude Academy's AI Fluency for K-12 Educators course asks for real work and some preparation. Choose a substantive task from your own job, due in the next week or two, that AI might genuinely help with. In your own notes, write down what "done" looks like, which parts AI can help with, and which parts stay yours. Before you start, confirm that you have stripped out any student, staff, or personnel data and that you have picked an appropriate tool. Only then do you run the 4D workflow (Delegation, Description, Discernment, Diligence) in Part II.